**Where to view or edit auto mode classifier rules in Claude Code**

A person who wants to read the rules behind Claude Code's auto mode classifier, or to adjust those rules, has a place for it inside a session. The release of August 25, 2026, numbered 2.1.246, added a dedicated tab for exactly this job. To reach it, run `/permissions` and open the tab labeled Auto mode.